The aim for the Anthropic SDK for Python is that a change to the OpenAPI spec updates dependent code directly, because the generator would emit everything that relies on generated output. Hand-written lists still exist in the meantime, and contributors keep adding tests that check them against the generated types. Such a test is retired when the generator takes over the code it protects. That is why the repository's `CLAUDE.md` says of tripwire tests, "They are a stopgap."